Claude Motion is a Claude capability for animating a user's own charts, text, shapes, and images. Anthropic's Claude changelog announced that it had left beta and become generally available, in an entry titled "Claude Motion is now generally available." The general availability applies to two account types, Claude's Team plan and Claude's Enterprise plan. The entry directs people who want to get started to the Help Center.